On her evening walks, Noor thinks aloud about reorganising her garden design business. She used to record voice memos and retype the good parts the next morning, losing half of them along the way.

Claude's voice mode and dictation work well together here. On the walk, Noor uses voice mode, a spoken conversation with Claude, to think the plan through. Once she has made up her mind, she asks Claude to sum it up. The conversation is saved like any other chat, so everything she talked through is there as text when she returns.

At her desk she reopens that chat and uses dictation, which turns speech into text in the message box, to send the follow-up. Claude can also draw on memory and her past conversations, so she can pick up where she left off.